**Q: Shouldn't a human be the first to review whatever an AI agent produces? Adding another step sounds slower.**

Claude Academy's course "Building Effective Human-Agent Teams" recommends putting a check ahead of the human review. On a human-agent team, the agent's key work should pass through one of three kinds of check before a person sees it: a rubric, a test, or review by a second agent. According to the course, this step shortens the time needed to finalize the agent's work, so it saves time rather than costing it. The person still sees the work afterward. The advice concerns the agent's key work, and whether such a check is possible is one of five readiness questions to ask before bringing agents in.